**Three codes tied to archiving: `tag_key_archived`, `tag_value_archived`, `tag_value_not_on_list`**

Each of these `400` error codes from the Claude Admin API's project tags beta can trace back to something archived:

* `tag_key_archived`: the tag key itself is archived.
* `tag_value_archived`: the key takes any value, but this value is archived on the list that the key keeps. Use another value.
* `tag_value_not_on_list`: the key takes only values on its list, and this one isn't active there. If the reason is that it's archived, have an owner restore it.